The CopilotKit finance assistant quickstart in anthropics/claude-quickstarts lists these among its prerequisites: Node 22 or newer, the `ant` CLI 2.0 or later, and Anthropic API credentials with the Managed Agents beta. The `ant` CLI provisions the agent and is installed with:

```sh
brew install anthropics/tap/ant
```

Credentials can take either of two forms, `ANTHROPIC_API_KEY` exported in the shell or an `ant auth login` profile. Both the SDK and the CLI find either form on their own.